# How to run Gate A on a multiple-choice item

Gate A is the first of two verification checks in `k12-check-for-understanding`, a math formative-check skill in Anthropic's `anthropics/k12-teacher-skills` repository. It tests whether an item has exactly one defensible answer. The stem is the question text, the key is the intended answer, and distractors are the intended wrong choices. The skill gives Claude this procedure.

1. Take every choice in turn, distractors included.
2. Write one line giving the strongest case that the choice is correct. Only what the stem and its figure state may be used.
3. Put the lines in the scratch file `/tmp/verify_notes.md`, not in `$OUTPUT_DIR`, where the handout and guide are kept.
4. Reject the line "Wrong because it isn't the key." The skill calls that the gate failing silently.
5. Count the choices whose case survives.

With one survivor, the item passes.

With two or more, the item cannot be answered as written, and the usual cause is a key that depends on a property the stem never named. The first repair is to name that property and keep the distractor. For example, "Which expression matches the picture?" leaves the reversed factor order open, while "Which expression shows the number of groups times the size of each group?" rules it out. Removing the choice is the second repair.

With no survivor, there are two possible causes. A figure may lack a description: if the stem, the choices and the figure's `<title>`/`<desc>` do not reveal the correct choice, a student who cannot see the picture is stuck as well, so the missing text is added and the gate is rerun. Otherwise the key is wrong and the item needs reworking.